# Spot the bug: four Claude API requests that return 400

Each exercise below earns a 400 `invalid_request_error` from the Claude API. This error is not retryable, so the request itself has to change.

**A.**

```json
{"model": "claude-opus-5-6", "max_tokens": 1024, "messages": []}
```

All three required parameters (`model`, `max_tokens`, `messages`) are present, but `messages` is an empty array. It needs at least one entry.

**B.** A config loader produces this field:

```json
"max_tokens": "1024"
```

The quotes make the value a string where an integer is expected. `max_tokens` must be a positive integer.

**C.** A request has a valid model ID and a non-empty `messages` array, and the API replies:

```json
{
  "type": "error",
  "error": {
    "type": "invalid_request_error",
    "message": "max_tokens: Field required"
  },
  "request_id": "req_011CSHoEeqs5C35K2UUqR7Fy"
}
```

The answer is in `error.message`: `max_tokens` was left out. The outer `type` says only `"error"`. The specific kind of failure is in `error.type`, and `request_id` sits at the top level, outside the `error` object.

**D.** The body is correct, yet `error.message` reads ``Unexpected value(s) `<value>` for the `anthropic-beta` header.``

The fault is in a header. There are two candidate causes: the beta value does not exist, or it exists and the organization is not enabled for it. The API uses identical wording for both, so check the spelling and the organization's access separately.

A body that is not well-formed JSON, such as one with an unclosed brace, gets the same 400. Validating before sending catches A through C: confirm that `model` is a valid model ID, `max_tokens` is a positive integer and `messages` is non-empty.